Hard-coding a price in an eval runner risks charging the old rate after the Claude app moves to another model. The `/claude-api build-eval` workflow avoids this by keeping pricing out of the runner, which records only `model` and `usage` on each `results.jsonl` row, plus `judge_model` and `judge_usage` when a model does the grading. Omitting that judge pair can hide up to half of real spend. The full viewer, when it is on disk, multiplies each model by its usage to obtain `cost_usd`; otherwise the same derivation is done at reporting time.